A crossword-construction helper written in Python fills grids with Claude Haiku 5.5. Its author wants that model to check stubborn corners with Claude Opus 5.6 during a long back-and-forth with the puzzle setter.

The Claude API advisor tool (beta) fits: the request's model, called the executor, consults the model named in the tool, called the advisor. The call goes through the beta client with the beta flag:

```python
response = client.beta.messages.create(
    model="claude-haiku-5-5",
    max_tokens=2048,
    betas=["advisor-tool-2026-03-01"],
    tools=tools,  # includes the advisor tool definition
    messages=messages,
)
messages.append({"role": "assistant", "content": response.content})
```

Over raw HTTP, the equivalent is the header `anthropic-beta: advisor-tool-2026-03-01`. The last line matters for the next turn: the whole `response.content` returns to `messages`, including any `advisor_tool_result` blocks. A Claude Opus 5.6 advisor returns encrypted output, which the helper can replay but cannot read.